Say a team wants the server's tool-call decisions to know that subagents should edit only test files. In a Claude Managed Agents (beta) multiagent session using the `auto` tool permission, that wish counts as the client's intent only if it is sent on the primary thread, in the text of a `user.message` event or in the description of a `user.define_outcome` event. One warning applies: the server can still read the rest of the session's text, which may influence a decision, including in favor of allowing a call.